Cleanup commands make Aisha nervous. She administers a shared Linux machine and lets Claude Code tidy up old build output, and she has seen how a delete command built from a shell variable can point somewhere unexpected. She reads every such command twice before it runs.

Claude Code has a dangerous-rm check that flags risky removals, and version 2.1.281 of September 23, 2026 widened it to three more target shapes. It began flagging a removal aimed at a shell variable followed by a top-level directory name, one aimed at a variable derived from the working directory, and one whose target is only a backslash. That release also changed the dangerous `rm` prompt in auto mode and `--dangerously-skip-permissions`: it waited 2 minutes for an answer, then denied the command with a rewrite hint. Setting `CLAUDE_CODE_DISABLE_DANGEROUS_RM_TIMEOUT=1` turns that timeout off.